An engineering background combined with a business role that leaves no room for writing code: this is how the speaker of the Code with Claude talk "Code less, query more with sub-agents and data" is described. The business lead in question is Kenta Yamamoto, who co-founded primeNumber and serves as its Chief Innovation Officer.